"Ten minutes, probably," says the developer of a Claude-powered SQL helper when asked how long the whole test suite will take. The guess has no measurement behind it, and a teammate is holding a deploy until the results arrive.

Wall-clock time for a full eval run should never be estimated from intuition. It comes from the pilot, the small trial run on a handful of inputs. Time the pilot end-to-end, then scale by the ratio of cases:

```
(pilot wall-clock) × (N cases / M pilot cases)
```

N is the number of cases in the full set and M is the number in the pilot. If 12 pilot queries took 3 minutes and the full set holds 240, the estimate is 3 × (240 / 12) = 60 minutes. That measured figure is the duration to state before starting the run.